Before a sales kickoff, Tomás wants to load a dozen audience questions into a Zoom meeting in one go, then pull up everything attached to that meeting to check it. His script already requests the permissions for handling one question at a time.

Those permissions are not the ones listed for this job. In the Zoom plugin for Claude, a partner-built plugin in anthropics/knowledge-work-plugins, the file `granular-scopes.md` maps endpoints to granular OAuth scopes (permission strings). It gives "Perform batch poll creation" the scope `meeting:write:batch_polls`, distinct from the single-poll `meeting:write:poll`. It gives "List meeting polls" the scope `meeting:read:list_polls`, distinct from `meeting:read:poll`. Both also have `:admin` and `:master` variants:

```
meeting:write:batch_polls
meeting:write:batch_polls:admin
meeting:write:batch_polls:master
meeting:read:list_polls
meeting:read:list_polls:admin
meeting:read:list_polls:master
```